Two failures shape how long an MCP webhook subscription lasts: a server delivering events after the client expected to be gone, and a server overwhelmed by refresh storms from very short lifetimes. The first is prevented because the server SHOULD grant no more than the client asked for. The second is prevented by letting the server raise a request to its own minimum. Whatever the server grants is the authoritative value. This suggest-and-grant arrangement is the webhook TTL (time-to-live) rule of SEP-3415, the Events Extension (created 2026-10-05, Final).